**Q: Can our security and legal tooling pull data from Claude Enterprise programmatically, or is everything manual?**

Claude Enterprise includes the Compliance API for this purpose. It gives programmatic access for three kinds of work: data loss prevention (DLP), eDiscovery, and regulatory needs. Conversations, which are retained according to your organization's policy, can be exported through the Compliance API. It also supplies activity logging for security monitoring, alongside the audit logs. If your team wants software rather than a person to retrieve conversation and activity data from Claude Enterprise, the Compliance API is the feature to use.